**Decision guide: planning a shopping assistant on Claude**

A retailer wants an assistant that answers questions from its product manuals and adapts to each customer. The choices below draw on the Claude Cookbook guide "Retrieval augmented generation", dated July 2, 2024 and written for older Claude 3 models. Its limits are the ones in force at that date.

**Which capabilities should the design rest on?**
Question answering and text analysis. These are the key enablers for interactive systems and personalized experiences. Question answering handles a customer's query, and text analysis covers sentiment analysis and understanding preferences.

**Prompt engineering or fine-tuning?**
If the assistant must work from retrieved documents such as manuals, prompt engineering has the edge: it is more effective than fine-tuning at helping a model understand and use external content. If the assistant must also keep its broad knowledge, prompt engineering again fits, because it preserves that knowledge. Fine-tuning carries the risk of catastrophic forgetting, in which general knowledge is lost.

**The Claude API or claude.ai for product photos?**

| Surface | Image limit (July 2024) |
|---|---|
| Claude API | up to 20 per request |
| claude.ai interface | 5 per turn |

A comparison of eight product photos at once fitted in a single API request and exceeded what one claude.ai turn allowed.

**What comes first if the team reaches Claude through Bedrock?**
Two installations precede everything else. The team installs and configures the AWS CLI, and it installs an SDK for accessing Bedrock. Authentication and creating a client follow once both are in place.